**Limiting git pushes to one organisation in srt**

To block pushes everywhere on a git host except one organisation, the Anthropic Sandbox Runtime (srt) README uses an object giving the path to deny, an exception and a reason, in a network config that also sets `"tlsTerminate": {}`:

```json
{"path": "git.example.com/**/git-receive-pack", "unless": ["git.example.com/my-org"], "reason": "Push to my-org only"}
```

A rule needing no exception or reason can be a bare string such as `"git.example.com/admin"`. Both shapes are valid entries in a network request rule, here `denyWrite`.